**Removed reply mode from a channel's config, synced, got a 400. Why?**

*Claude Tag API, Slack channel. Clearing instructions worked fine the same way.*

The reply mode, which sets how Claude takes part in a channel, is a setting you can't clear. Your sync presumably sent `null` for it, and a request that clears a stored reply mode returns `400`. Since the API stores none of the settings when it rejects one, the other changes in that request weren't saved either.

Fix the sync so that it sends a reply mode only when your configuration declares one. Otherwise leave the reply mode out of the request, and it keeps its value. The Claude Tag API is in beta and is available to Claude Enterprise organizations only.